Whether a chat, file, or session is covered by your own key comes down to when it was written. Anything written after your key took effect is within its reach, subject to the data types your product covers. Anything older stays under Anthropic's key, and no re-encryption moves it over. This is how Anthropic's customer-managed encryption keys (CMEK) treat existing data.